**`VIDEO_SDK_TOKEN_ENDPOINT`**

`VIDEO_SDK_TOKEN_ENDPOINT` is a required variable in the Zoom Plugin's Video SDK Unity reference. It stores the URL from which the Unity app fetches its token. Unlike the key and secret, which come from Zoom Marketplace, its value comes from the developer's own backend deployment config. The Zoom Plugin is a partner-built Claude plugin for Zoom integrations, published in anthropics/knowledge-work-plugins on GitHub.